**Where does the cookbook's `VectorDB` get its Voyage key from?**

*I noticed `VectorDB("base_db")` gets called with only a name in the Claude Cookbook's Contextual Retrieval guide. No key anywhere. How does it authenticate for embeddings?*

The constructor falls back to an environment variable. In the September 2024 guide's Python class, `api_key` defaults to `None`, and when no key is passed it reads `VOYAGE_API_KEY` before building the Voyage AI client that generates embeddings:

```python
def __init__(self, name: str, api_key=None):
    if api_key is None:
        api_key = os.getenv("VOYAGE_API_KEY")
    self.client = voyageai.Client(api_key=api_key)
```

So you have two options: set `VOYAGE_API_KEY` in your environment and call `VectorDB("base_db")`, or supply a key through the `api_key` argument, in which case the variable isn't consulted. This Voyage key is separate from `ANTHROPIC_API_KEY`, which the Anthropic client uses.